The head of developer productivity at an insurance company has a handful of enthusiasts using AI coding tools and several hundred engineers who are not. He has to present a rollout plan and is unsure what should come first.

Anthropic lays out an order in "How to scale agentic coding across your engineering organization," its article on adopting agentic coding tools such as Claude Code, which handle multi-step tasks:

1. Start with a focused pilot group. The article suggests 20-50 developers who already use AI-assisted tools.
2. Develop internal expertise.
3. Build the infrastructure that supports success.
4. Expand deliberately through events like hackathons and through internal champions.

Anthropic's reasoning is that effective rollouts balance speed with learning. Successful organizations build expertise incrementally while maintaining momentum, instead of deploying to everyone at once or creating lengthy pilot phases.